`material-contract-schedule` is a skill in the corporate-legal plugin of Anthropic's claude-for-legal repository, and it builds one specific table: the disclosure schedule. It can consume the output of the plugin's `tabular-review` skill directly. That skill produces a grid of documents and data points, and the reason given for the direct handoff is that "the schedule is a filtered, reformatted view of a tabular review."